**Three topics in "Model IDs and versioning"**

At https://platform.claude.com/docs/en/about-claude/models/model-ids-and-versions, the Claude Platform page "Model IDs and versioning" explains how three things work:

- model IDs
- aliases
- pinned snapshots

A model ID is the identifier of a model on a given platform. Claude Mythos 5.1, which only verified organizations can use, has the ID `claude-mythos-5-1` on the Claude API and on Microsoft Foundry, while Amazon Bedrock identifies it as `anthropic.claude-mythos-5-1`. Questions about aliases and pinned snapshots belong on the same page.